Revenue, funding, headcount and firmographic data help rank the companies that a prospecting search turns up in the Apollo plugin for Claude Code and Cowork. The step takes the domains of the top 10 company search results and enriches them in bulk. The `/apollo:prospect` skill does this with the tool `mcp__claude_ai_Apollo_MCP__apollo_organizations_bulk_enrich`.